Legacy ZDR coverage for a feature of Claude in Microsoft Foundry is worked out from three references. Legacy ZDR stands for legacy zero data retention, an arrangement Anthropic enables per Azure subscription. First, Anthropic's feature eligibility table must mark the feature as eligible. Second, the Foundry feature support list shows whether Foundry offers that feature at all. Third, the list titled "What Legacy ZDR does not cover" gives the exclusions to rule out.